# Tutorial: asking Claude about meeting minutes and showing the quoted line (C#)

A citation ties part of Claude's answer to a passage in a document that the request supplied. This tutorial uses the Anthropic C# SDK and `claude-opus-5-6` on a short set of minutes.

**Step 1: wrap the text as a document.** A `DocumentBlockParam` takes `new PlainTextSource("...")` as its `Source`, along with a `Title`.

**Step 2: opt in.** Citations are enabled on the document block itself with a `CitationsConfigParam`. A second document would get its own setting.

**Step 3: ask.** The question is a `TextBlockParam` placed after the document in the user message's `List<ContentBlockParam>`.

```csharp
var response = await client.Messages.Create(new MessageCreateParams
{
    Model = "claude-opus-5-6",
    MaxTokens = 1024,
    Messages =
    [
        new UserMessageParam
        {
            Content = new List<ContentBlockParam>
            {
                new DocumentBlockParam
                {
                    Source = new PlainTextSource("The launch moved to May. Dana owns the demo."),
                    Title = "Team minutes",
                    Citations = new CitationsConfigParam { Enabled = true },
                },
                new TextBlockParam { Text = "Who owns the demo?" },
            },
        },
    ],
});
```

**Step 4: read the citations.** They are found on `TextBlock.Citations` as `TextCitation` unions. A block with nothing to cite has null there, which the `?? []` below covers.

```csharp
foreach (var text in response.Content.Select(b => b.Value).OfType<TextBlock>())
{
    Console.WriteLine(text.Text);
    foreach (var citation in text.Citations ?? [])
    {
        switch (citation.Value)
        {
            case CitationCharLocation c:
                Console.WriteLine($"\"{c.CitedText}\" at {c.StartCharIndex}-{c.EndCharIndex}");
                break;
            case CitationPageLocation p:
                Console.WriteLine($"\"{p.CitedText}\" on pp. {p.StartPageNumber}-{p.EndPageNumber}");
                break;
        }
    }
}
```

These minutes are plain text, so `CitationCharLocation` with its character indexes is the case that applies. The `CitationPageLocation` case is there for minutes supplied as a PDF, whose citations report page numbers.